**Our Docker Compose setup for self-hosted Claude Managed Agents runs fine. We're planning to put real traffic on it next week. Any objections?**

One big one: the Compose stack, meaning the server, its PostgreSQL database and the workers running on one machine, is for development and not for production. It serves plain HTTP, and agent tools run in containers on the Docker host, which is why that host should hold nothing you need to protect.

For production, Anthropic recommends deploying self-hosted Claude Managed Agents on Kubernetes with the two Helm charts that belong to the release. Keep the Compose stack for trying agents out and running first sessions, and plan the production rollout around those charts.